**For a Zoom web app behind AWS CloudFront, I believe the isolation headers can be added with a response headers policy. Do I have that right?**

You do. The Meeting SDK Web reference in the partner-built Zoom plugin, from Anthropic's knowledge-work-plugins repository, uses a CloudFront Response Headers Policy to set up cross-origin isolation, which SharedArrayBuffer (the shared-memory web API behind Zoom's advanced features) requires. There are three steps:

1. Go to CloudFront > Policies > Response headers.
2. Create a custom policy with `Cross-Origin-Opener-Policy: same-origin` and `Cross-Origin-Embedder-Policy: require-corp`.
3. Attach the policy to your distribution.